**Are booleans, nulls and default values OK in a Claude structured outputs schema?**
*Porting a settings schema and not sure what carries over.*

All three are. Structured outputs, where Claude's answer is constrained by a JSON Schema, cover every basic type: object, array, string, integer, number, boolean and null. Each of them may carry a `default`, and `required` is supported. The rule to watch concerns objects, which must set `additionalProperties` to `false`. Any other value returns a 400 error.

```json
{
  "type": "object",
  "properties": {
    "dark_mode": { "type": "boolean", "default": false },
    "font_size": { "type": "integer" }
  },
  "required": ["font_size"],
  "additionalProperties": false
}
```

Be aware that some rules and limits differ on Claude 5.5 and earlier models.